`claude_tag_category` gives the spend category of Claude Tag (Claude in Slack) usage in `GET /v1/organizations/analytics/usage_report`, the legacy Claude API usage report for Claude Enterprise organizations (scope `read:analytics`). `engaged` means a person addressed Claude in a channel or thread, `proactive` means Claude responded without being addressed, `scheduled` means a scheduled routine ran, `monitoring` means Claude was watching a channel it was asked to monitor, and `dm` means direct messages with Claude. The field is filled only when listed in `group_by[]`, is null for usage that is not Claude Tag, and may gain new categories over time.